**Why an organization's policy keeps applying after a mistake in it**

An administrator's error in one entry does not switch off an organization's Claude Code policy. The valid parts of the file go on being enforced, and certain keys revert to a stricter value until someone corrects the problem. A document that isn't valid JSON at all is treated differently, under its own parse-failure case. This is how Claude Code handles invalid entries in managed settings, the organization-deployed level that includes `managed-settings.json`.